A client secret lets a confidential Claude Platform OAuth (beta) client authenticate without a client assertion (a JWT from its identity provider). It travels in the request body as `client_secret` and takes the place of both `client_assertion_type` and `client_assertion`:

```json
{
  "client_id": "YOUR_CLIENT_ID",
  "client_secret": "YOUR_CLIENT_SECRET"
}
```

Other locations fail. `auth.claude.com` rejects credentials in a URL query string and doesn't read them from an HTTP Basic `Authorization` header. The pushed authorization request (PAR) endpoint can even refuse a request that has such a header.